Transcripts saved by a tabletop-game rules helper occasionally begin in the middle of the agent's explanation. Its Go server posts the player's question, writes a row to its database, and only then connects to hear the answer.

Ordering is the cause. A Claude Managed Agents session delivers its events over a server-sent events (SSE) stream, and that stream carries only what happens after it is opened. Anything the agent emits during the database write is not on it. With the Go SDK, call `StreamEvents` first and `Send` second:

```go
stream := client.Beta.Sessions.Events.StreamEvents(ctx, session.ID, anthropic.BetaSessionEventStreamParams{})
defer stream.Close()

if _, err := client.Beta.Sessions.Events.Send(ctx, session.ID, anthropic.BetaSessionEventSendParams{
    Events: []anthropic.BetaManagedAgentsEventParamsUnion{{
        OfUserMessage: &anthropic.BetaManagedAgentsUserMessageEventParams{
            Content: []anthropic.BetaManagedAgentsUserMessageEventParamsContentUnion{{
                OfText: &anthropic.BetaManagedAgentsTextBlockParam{Text: "Can a stunned piece still block?"},
            }},
        },
    }},
}); err != nil {
    panic(err)
}
```

Reading with `stream.Next()` starts after the send, on a stream that was already open when the turn began.